`anthropic` names two of Anthropic's SDKs for the Claude API: the Python package and the Ruby gem. Both begin using API version `2026-10-21` at the same version number, 2.0.0. A Python project upgrades the `anthropic` package to 2.0.0, and a Ruby project upgrades the `anthropic` gem to 2.0.0. Each SDK sends the API version that was current when its major version was released, so this upgrade is what performs the switch from `2023-06-01`.